**`tempfile.gettempdir()` as the destination for a Skill's presentation**

`tempfile.gettempdir()` supplies the system temp directory when Python code saves a presentation made by Claude's PowerPoint Agent Skill. Here `file_id` was extracted from the Messages API response and `client` is the Claude SDK client:

```python
import tempfile
from pathlib import Path

if file_id:
    output_path = Path(tempfile.gettempdir()) / "renewable_energy.pptx"
    file_content = client.files.download(file_id=file_id)
    file_content.write_to_file(output_path)
```

The `if file_id:` guard skips the work when no ID was found. Otherwise the code builds the path, downloads through the Files API and writes the file.